`message_start` names a different model depending on when a refusal happens in a stream under server-side fallback, the Claude API beta that retries refused requests on another model. For a refusal before any output, it names the fallback model. The first event waits for the fallback attempt to start, and the `fallback` block marking the handover comes before the answer. For a refusal partway through, `message_start` names the requested model. The open block closes, the `fallback` block arrives, and the fallback model continues.